"Summarization with Claude" is a Claude Cookbook guide written by Alexander Bricken and published on August 7, 2024. It covers a range of techniques for summarizing documents with Claude and uses legal documents as its main case. Its topics include writing summarization prompts, extracting specific metadata, handling documents that run beyond typical token limits, evaluating summary quality with automated methods, and improving results iteratively. Although the worked material is legal, the guide aims to give readers a framework they can apply to their own use cases.